**Briefing: What Goes In and Out of the Malwarebytes Plugin for Claude**

Information moves two ways through the Malwarebytes plugin listed in the Claude marketplace. It comes to the user as the result of a check, and it goes to Malwarebytes as a report.

**To the user.** The plugin's listing says that users get scam verdicts instantly, along with domain ownership details and risk levels. It describes these results as applying to suspicious messages, shortened URLs and unknown callers, and as arriving before the user replies, clicks or calls.

**To Malwarebytes.** Users can also send suspicious indicators back to Malwarebytes. The listing gives the aim of such reports as helping to protect others, so the plugin serves people beyond the one who ran the check.

**The tool set.** The plugin comes with six tools. Three have "check" in their names: `reputation-check_email`, `reputation-check_link` and `reputation-check_phone`. The other three are `reputation-report`, `reputation-scan_all` and `reputation-whois`. The listing gives these six by name, and it describes the plugin's checking and reporting abilities in a separate summary.

**Points to retain.** The count of tools is six, and all of them start with `reputation-`. The claims about instant verdicts, ownership details and risk levels come from the plugin's own marketplace listing. Reports of suspicious indicators go to Malwarebytes.